**Q: We route Bedrock calls through our own gateway. How do I tell Claude Code to use that address instead of the normal one?**

Set the environment variable `ANTHROPIC_BEDROCK_BASE_URL`. It overrides the Amazon Bedrock endpoint URL that Claude Code uses and exists for custom endpoints or gateways like yours. In Bash or Zsh, with your gateway's URL in place of the example value:

```bash
export CLAUDE_CODE_USE_BEDROCK=1
export ANTHROPIC_BEDROCK_BASE_URL=https://bedrock-runtime.us-east-1.amazonaws.com
```

The PowerShell equivalent of the second line is:

```powershell
$env:ANTHROPIC_BEDROCK_BASE_URL = "https://bedrock-runtime.us-east-1.amazonaws.com"
```

The variable is optional, so people with no custom endpoint or gateway can leave it unset. `CLAUDE_CODE_USE_BEDROCK=1` is what enables the Bedrock integration itself.